**Creating a workspace and adding its members from Terraform**

Setting up a team's workspace on the Claude API and then adding people to it touches `anthropic_workspace` and `anthropic_workspace_member` in the Anthropic Terraform provider. A workspace-scoped Developer API key can't do either. An Admin API key is accepted, yet membership changes should use a token with the `org:admin` scope, and so should changes to external keys and OpenTelemetry destinations. Such a token comes from a federation rule with `org:admin` or from logging in with `--scope org:admin`. It also covers organization user data sources.